**ZDR eligibility of automatic and explicit Claude prompt caching**

ZDR (zero data retention) eligibility covers both forms of Claude prompt caching, automatic and explicit, with restrictions for Covered Models. Anthropic does not store the raw text of prompts or Claude's responses, except when a model's own data retention requirements apply or when storage is needed to comply with law or combat misuse. The cache itself consists of KV (key-value) representations and cryptographic hashes, held only in memory and never stored at rest. Entries last at least 5 minutes (standard) or 1 hour (extended) and are then deleted promptly, though not immediately.